A new hire in finance says she can't find the budgeting add-on that the company publishes for claude.ai, while her teammates have it. The helpdesk technician needs to know who the add-on is actually meant for.

For an organization-owned Plugin, that is recorded in its installation settings, which say which members the Plugin is for. The Claude API's List Plugin Installation Settings endpoint returns them:

```
GET /v1/organizations/plugins/{plugin_id}/installation_settings
```

The settings come back most recently created first. An installation setting applies to the whole organization or to one RBAC Group, a group of users in the Claude Enterprise tenant. Reading the list shows the technician which settings the budgeting Plugin has, so he can see whether one applies to a particular group and then check whether the new hire belongs to it.